**Q: I only typed a few short messages in Claude Code, so why is so much of its memory already used? I assumed only my prompts counted.**

Your prompts are just one contributor. Claude Code's context window, the finite space Claude can hold in working memory, grows with all of these:

- each prompt or message you send
- each file Claude reads
- each command or tool call Claude runs
- each tool call result Claude receives

A one-line request that leads Claude to open several files and run some commands adds all of that activity to the window, not only your sentence. To see where the space went, run `/context`, which reports the context size and the categories using the most room.